**Worked example: registering a C# MCP server on Windows**

Priya has finished the C# weather server from the Model Context Protocol (MCP) "Build an MCP server" tutorial. Her project is in `C:\Users\priya\weather`, and she wants Claude for Desktop to use it.

She first starts it by hand from the project folder:

```powershell
dotnet run
```

The server comes up and listens for incoming requests on standard input/output, the STDIO transport that it was built with.

Next she opens the Claude for Desktop configuration in VS Code from PowerShell:

```powershell
code $env:AppData\Claude\claude_desktop_config.json
```

That location is specific to Windows. A colleague on macOS would open `~/Library/Application Support/Claude/claude_desktop_config.json`, and one on Linux would open `~/.config/Claude/claude_desktop_config.json`.

She enters the server, doubling every backslash in the absolute project path:

```json
{
  "mcpServers": {
    "weather": {
      "command": "dotnet",
      "args": [
        "run",
        "--project",
        "C:\\Users\\priya\\weather",
        "--no-build"
      ]
    }
  }
}
```

Claude for Desktop learns two things from this entry. The key `weather` is the server's name. The `command` value followed by the `args` list is the launch instruction, which here amounts to `dotnet run --project C:\Users\priya\weather --no-build`. Compared with her manual `dotnet run`, the configured command adds the `--project` path and the `--no-build` flag. Priya saves the file and restarts the app.